**I like strict schemas. Should my Compliance API Activity Feed handler reject activity types or fields it doesn't know?**

No, write it to be forward-compatible. The feed already produces hundreds of distinct activity types, and new ones ship over time. A handler that fails on anything unfamiliar would stop working when that happens.

Two habits prevent this. First, pass through any unrecognized value of the activity's `type` or of `actor.type`, the discriminator that identifies who or what acted. Second, ignore fields that your handler doesn't expect. In practice, a switch over `type` or `actor.type` needs a default branch that forwards the activity and doesn't raise an error.